A marketing manager is tired of campaign work scattering across tools between brief and finished page. An end-to-end example in claude.com's August 2026 article on monday.com keeps it inside a single board item. The marketer and content lead shape the brief there. A Strategist Agent, built with monday Agents, turns that input into a structured brief covering objective, messaging pillars, channel breakdown, and success metrics. A Landing Page Builder, running on Claude Managed Agents in the company's own environment, pulls the approved brief and generates a new variant of an existing landing page, which lands back on the item automatically. Before approval, a Brand Reviewer, also a Claude Managed Agent, checks the page against brand guidelines and legal standards and flags anything needing human attention. The manager then makes one decision: publish or refine.